**My workbook has no blocked label, but its formulas reference another workbook that does. I assumed Claude follows those references and checks the label at the other end. Right?**

That assumption is wrong. Sensitivity label blocking for Claude for Excel, PowerPoint, Word, and Outlook does not cover embedded or linked content. Embedded files, links, and formulas or fields that point to other files all sit outside it. A formula in your workbook that refers to a file with a blocked Microsoft Purview label is therefore not covered, and neither is a file embedded in a presentation or a Word field pointing elsewhere. This holds wherever the setting applies: Enterprise plans, with members signed in through an account in their Claude organization.